An administrator in Claude for Government decides, plugin by plugin, whether members receive it with no action on their part or pick it up themselves. To have a plugin installed on Claude Desktop for all members, the setting is **Auto-install**. To make it available among the organization's plugins in Claude Desktop so that each member installs it if they want it, the setting is **Members choose**. This choice is called the install behavior. It can be switched later on the plugin's row on the **Plugins** card, and the change has to be saved.